To let one particular tool run unprompted in Claude Code, or to block it outright, you keep your chosen permission mode (the session setting for what Claude does without asking) and layer something over it: permission rules. Writes to protected paths are a different matter, because each mode, from `default` to `bypassPermissions`, handles them according to a rule of its own.